**`BetaEffortCapability`**

`BetaEffortCapability` describes a model's support for effort (reasoning_effort) in the Claude platform's beta Models API. Alongside an overall `supported` boolean, it has one entry for each effort level: `low`, `medium`, `high`, `xhigh` and `max`. Every level's entry is a `BetaCapabilitySupport` object, which holds a single `supported` boolean. Only `xhigh` can be null instead.

```json
{
  "high": {"supported": true},
  "low": {"supported": true},
  "max": {"supported": true},
  "medium": {"supported": true},
  "supported": true,
  "xhigh": null
}
```